Priya runs a three-person landscaping company and is considering having an AI assistant read her client and supplier agreements. First she wants to know which mistakes its makers planned for.

Anthropic's Small Business plugin, published in the anthropics/knowledge-work-plugins repository on GitHub, includes a contract-review skill. That skill has a reference file, `small-business/skills/contract-review/reference/gotchas.md`, which covers four edge cases in contract analysis. Each is written as a Good/Bad pair that shows a poor response beside a better one.

The four cases are flagging standard boilerplate as a red flag, overlooking clauses that are missing, truncating large PDFs mid-analysis, and ignoring whether a contract is a counterparty's template or a negotiated draft. The plugin does not provide legal advice, and Priya should review its outputs herself, with a qualified professional where appropriate.